**There are a lot of files in the Zoom plugin's Unreal skill folder. What order should I read them in?**

The `zoom-meeting-sdk-unreal` skill, part of the partner-built Zoom plugin in Anthropic's knowledge-work-plugins repository, numbers nine files under its "Start Here" heading. Begin with `unreal.md`. Two concept files come next, `concepts/lifecycle-workflow.md` and then `concepts/architecture.md`. Fourth is the join/start pattern example, `examples/join-start-pattern.md`, and fifth is `scenarios/high-level-scenarios.md`. Three reference files follow in this order: `references/unreal-reference-map.md`, `references/environment-variables.md` and `references/versioning-and-compatibility.md`. The list ends with `troubleshooting/common-issues.md`. All nine belong to the skill's guidance on integrating the Zoom Meeting SDK into Unreal Engine projects.